**Q: Only one part of my ip-legal profile is out of date. Do I have to redo the whole interview?**

You don't. The ip-legal plugin in Anthropic's claude-for-legal repository builds your practice profile, its written record of how your IP practice works, through a setup skill called cold-start-interview. To re-interview just one part of the profile, pass that part's name after `--redo`:

```
/cold-start-interview --redo <section>
```

Replace `<section>` with the part of the profile you want to revisit. The other option is to edit the config file directly. It is a plain text file at `~/.claude/plugins/config/claude-for-legal/ip-legal/CLAUDE.md`.